An editor-tools developer at a film post-production studio already reads Claude chats and files with one credential. Reusing it for a timeline of organization events seems natural, but the request is rejected.

The timeline needs the Compliance API's Activity Feed at `GET /v1/compliance/activities`. That endpoint accepts either `read:compliance_activities` or the read-only audit scope `read:org_audit`. A Compliance Access Key (`sk-ant-api01-...`) created with neither receives a 403 `permission_error`, even though it works on other endpoints.

Since the scopes of a Compliance Access Key are fixed at creation, the developer has two routes. One is a new key that includes `read:compliance_activities`. The other is a Claude Console Admin API key (`sk-ant-admin01-...`) that carries the scope. An Admin API key created while the Compliance API was not enabled for the organization lacks it and fails in the same way.